**Our support team works out of a shared Outlook mailbox. Do I have to configure something extra so Claude can search it?**

No. For work or school accounts, the Microsoft 365 connector for Claude includes shared mailbox access through the `Mail.Read.Shared` permission. A user can search any shared mailbox they have delegate access to, whether that's full access or folder-level delegation. You need only the standard Microsoft Entra admin consent and the delegate permissions already configured in Microsoft 365.

The connector's Outlook read permissions are delegated, meaning Claude acts on behalf of each user. They also include `MailboxFolder.Read` for the mailbox folder structure, `MailboxItem.Read` for items in the mailbox, and `MailboxSettings.Read` for settings such as the user's timezone.